Directory servers without a URL are MCP directory entries that have no `url` because their endpoint is dynamic. Anthropic's create-cowork-plugin skill explains that a Cowork plugin can reference such a server by name instead. The condition is that the server name in the plugin's MCP config matches the name of the directory entry; when it does, the reference is treated the same as a URL match.